An escape-room design tool on `claude-fable-5-2` has two stages. In the first, Claude invents puzzles; in the second, it prices props with another system prompt and a supplier-lookup tool. The conversation already holds a summary followed by recent turns with thinking, and the developer needs a clean handover.

Switching directly would not harm the summary. The Claude API still accepts a compaction block (compaction is in beta, header `compact-2026-09-04`) when a later request uses another `system`, other `tools`, or another model that supports on-demand compaction. The change can, however, invalidate the thinking in kept turns, the turns after the block, on a model with preserved thinking.

To change `system` or `tools` without invalidating any kept thinking:

1. Compact the whole conversation, so that no turns are kept.
2. Send the pricing prompt and supplier tool on the next request.